A holding company runs several subsidiaries as linked organizations under one parent on Claude Enterprise. Helen, on the central IT team, has been asking each subsidiary's admin to send her details of their plugin marketplaces by email.

She can read them herself with Get Plugin Marketplace in the Claude API's Plugins API, using its optional `organization_id` query parameter. This works for a key with the `read:org_audit` or `read:compliance_org_data` scope that was created for all of the parent's linked organizations; the latter scope is accepted only while the Compliance API is enabled. With such a key, `organization_id` names a child organization of that parent, which is read instead of the organization where the key was created. The value is either the child's UUID or its ID with the `org_` prefix.

```bash
curl "https://api.anthropic.com/v1/organizations/plugin_marketplaces/$MARKETPLACE_ID?organization_id=$CHILD_ORG_ID" \
    -H 'anthropic-version: 2026-10-21' \
    -H "Authorization: Bearer $ANTHROPIC_API_KEY"
```